**Design note: an automated documentation service built on Claude's text editor tool**

*Purpose.* The service has Claude add docstrings, comments and README files to repositories. It uses the text editor tool, an Anthropic-defined tool that gives Claude direct access to view and modify a code base. Automated documentation is one of several uses for it. The same integration could later support code review, a debugging assistant, file format conversion or a place inside an IDE.

*Execution.* Because the tool is client-side, file operations happen in our environment. The service sends requests to the Messages API (`/v1/messages`), executes the file commands that come back and returns the results.

*Deployment.* Platform choice is open. Besides the Claude API, the tool is available on Microsoft Foundry, on Claude Platform on AWS, on Amazon Bedrock and Amazon Bedrock (bedrock-runtime), and on Claude Models on Google Cloud in both its Anthropic managed and Google managed forms.

*Cost model.* The tool shares the pricing structure of other tools used with Claude. We pay the selected model's standard prices for input and output tokens, and the tool brings additional input tokens of its own. With `text_editor_20250728`, those come to 745 on Claude 4.6 and earlier models, or 974 on Claude Mythos Preview and on Claude 4.7 and later models. Ten requests on Claude Opus 4.7 would therefore include 9,740 input tokens of tool overhead.

*Data handling status.* On `/v1/messages`, the text editor tool is eligible for HIPAA readiness. It is also eligible for zero data retention, subject to the restrictions on Covered Models.